An aquarium-supply store's restocking agent checks inventory through an MCP server and crunches sales files in a container. Reasoning that the server now remembers the conversation, the developer plans to send those connection details only once.

That plan misjudges what a message thread keeps. This beta Messages API feature (header `message-threads-2026-08-12`) stores the conversation, but the API retains no MCP server URLs, no MCP tokens and no container `id`. Every request that uses them, create or continue, must therefore include `mcp_servers` and `container`.

`system` and `tools` work the opposite way: they belong in the create request only, and including them on a continue request returns a 400. When resending, keep `mcp_servers` (apart from each server's authorization token) and the `skills` in `container` unchanged, since a difference there causes a 400 `thread_fingerprint_mismatch`.